**Q: Without a container, how does sandbox-runtime stop Claude Code from touching files it shouldn't? And how do I tell it what's allowed?**

Anthropic's sandbox-runtime, a container-free isolation tool for Claude Code and Agent SDK agents, leans on primitives of the operating system. On Linux that is `bubblewrap`, and on macOS it is `sandbox-exec`. Through them it applies two path-based lists that you supply: an allowlist for writes and a deny list for reads. Note the asymmetry, since you name where writing is permitted and where reading is blocked. Configuration is JSON-based and consists of lists of filesystem paths and of network domains.